The PayPal connector is an entry in the Claude marketplace that carries the tagline "Access PayPal payments platform." It is a PayPal MCP server, where MCP stands for Model Context Protocol, and it enables AI agents to interact with the PayPal platform. The listing offers an "Add to Claude" link, through which the connector can be added to Claude.